A general partner, traveling between board meetings, learns from Claude that a consultant's invoice is waiting on her sign-off. She would like to tell Claude to approve it and send the money.

That isn't possible through Ceviche MCP, the connection that lets Claude read a team's books in Ceviche, the finance operations platform for venture funds and fund administrators. Its listing in the Claude marketplace says: "Every tool is read-only. Claude cannot create, change, approve or pay anything."

The limit covers every tool in Ceviche MCP, so none of them offers a way around it. She can ask Claude which bills are waiting on approval and who they're waiting on, or how a bill was allocated across funds. Approving the invoice, paying it, editing it or entering a new bill cannot be done by Claude through this connection.